An online retailer's agent rewrites product descriptions, sometimes hundreds at once. The developer already blocked it from inventing helpers for ordinary delegation, and he asks whether the large batch jobs are now restricted to his approved writer agents too.

They aren't yet. His agent uses the `multiagent_20261001` type in Claude Managed Agents (beta), and the batches go through dynamic workflows, runs the agent starts for work with many pieces. Agents the coordinator defines itself are controlled by `inline_agents`, and with workflows on it has to be disabled in two places. Disabling it under `subagents` alone is not enough.

The full setup has three parts:

1. Set `subagents.inline_agents` to `{"type": "disabled"}`.
2. Set `workflows.inline_agents` to `{"type": "disabled"}`.
3. List the approved workers in `workflows.predefined_agents`.

He has done the first step. The other two cover the workflow runs.